Only two engineers at a code-review tool company are meant to manage security sign-offs. The developer who built an alert for other editors typed those two email addresses into it, and he doubts that addresses will stay accurate.

Anthropic's sample allowlist rule for Security posture on Claude Platform keys on `actor.user_id`, because `actor.email_address` is the address the person had when the activity was recorded. He keeps the two `user_id` values in his SIEM (security information and event management system) as `allowed_user_ids` and runs this over stored Compliance API Activity Feed activities:

```sql
type == "org_security_control_attestation_updated"
AND actor.type != "system_actor"
AND NOT (actor.type == "user_actor" AND actor.user_id IN allowed_user_ids)
```

The rule fires when an attestation is recorded, changed, saved again, or cleared by any actor other than a listed `user_actor` or a `system_actor`.